A team running nightly regression tests on a customer support bot has a pipeline with two steps: submit thousands of test conversations to Claude, then score the answers. Right now someone starts the scoring step by hand each morning.

With the Message Batches API, which handles the submitted requests asynchronously as a Message Batch, a polling loop can hold the pipeline until processing finishes. In the Python SDK, the loop retrieves the batch, exits when `processing_status` equals `"ended"`, and otherwise sleeps 60 seconds before the next check:

```python
import time

client = anthropic.Anthropic()

MESSAGE_BATCH_ID = "msgbatch_01HkcTjaV5uDC8jWR4ZsDV8d"

message_batch = None
while True:
    message_batch = client.messages.batches.retrieve(MESSAGE_BATCH_ID)
    if message_batch.processing_status == "ended":
        break

    print(f"Batch {MESSAGE_BATCH_ID} is still processing...")
    time.sleep(60)
print(message_batch)
```

The scoring code goes after the loop, where results are known to be ready. Replace the sample ID with the `id` returned when the batch was created.